Does separating customers' traffic on the Claude API mean telling Anthropic who those customers are? It does not. An operator of a support chatbot, for example, can have each app user's requests distinguished from the others' without handing over identifying information about any of them. The feature that works this way is user profiles, and the point holds both when a profile is created for an end customer and when it is used on requests.